Applying filters starts again from the unfiltered rows and then refreshes the KPI cards, charts and table:

```javascript
applyFilters() {
    // Filter logic
    this.filteredData = this.rawData.filter(row => {
        // Apply each active filter
        return true; // placeholder
    });
    this.renderKPIs();
    this.updateCharts();
    this.renderTable();
}
```

The first draw differs: `init()` runs `setupFilters()`, `renderKPIs()`, `renderCharts()` and `renderTable()`. Both methods belong to a `Dashboard` class that stores `rawData`, `filteredData` and `charts` and is constructed from the embedded `const DATA` array. The code comes from the base template of the `/build-dashboard` skill in Anthropic's Data Analyst plugin.